**I approved one command for the session. Why is Claude now bringing up lockfiles?**

Your approval extends to everything that command ends up executing. Once the eval runner for `/claude-api hillclimb` is on the session allowlist, whatever it runs does so under your standing approval for the rest of the session, and that includes its dependencies. Pinning keeps that code fixed: keep a lockfile and install from it.

```bash
npm ci
```

The runner's harness-integrity gate hashes a lockfile located beside the runner or in the directory it is run from, so an edit to that lockfile stops the next run until you approve it. The gate does not look inside `node_modules/` or at interpreter and SDK versions.